**Three hundred engineers and no wish to hand out tokens**

Tomasz runs IT for an engineering firm that has Claude Desktop on third-party inference. He wants Claude to reach GitHub for 300 people without creating and delivering a credential for each of them.

The local GitHub connector suits him. Claude Desktop's two GitHub connectors expose the same family of GitHub tools and differ in where the server runs and how users authenticate. The remote connector runs on GitHub's infrastructure and needs a personal access token that the administrator issues and distributes. The local connector is bundled in the app, runs on each user's device, and has no tokens to issue.

Users of the local connector sign in through OAuth device flow, and the token is stored encrypted on the device. In Claude Desktop 20.10192.0 or later they can use their GitHub CLI sign-in instead, in which case GitHub CLI keeps the token.